# Telling a federation error from an STS 403 on Claude Platform on AWS

Requests to Claude Platform on AWS, Anthropic's Claude API behind AWS authentication, pass through a gateway. The gateway calls AWS STS as the requesting principal, gets a JWT and forwards it to Anthropic. That exchange depends on one account setting and two permissions, and each gap has its own symptom.

| Symptom | Level | Fix |
| --- | --- | --- |
| Every request fails with a federation error | AWS account | Enable outbound web identity federation, once per account new to the platform. Amazon Bedrock doesn't require it. |
| 403 `permission_error` naming `sts:GetWebIdentityToken` or `sts:TagGetWebIdentityToken` | Principal | Grant the named action. |

The 403 appears for SigV4 and API key callers alike, even when all the needed `aws-external-anthropic` actions are allowed. Administrator access and the `AnthropicFullAccess`, `AnthropicLimitedAccess` and `AnthropicReadOnlyAccess` managed policies include both STS actions. A custom policy must grant them itself, and it can limit the first one the way those managed policies do:

```json
{
  "Effect": "Allow",
  "Action": "sts:GetWebIdentityToken",
  "Resource": "*",
  "Condition": {
    "ForAnyValue:StringEquals": {
      "sts:IdentityTokenAudience": [
        "https://api.anthropic.com",
        "https://platform.claude.com"
      ]
    },
    "StringEquals": {
      "aws:CalledViaLast": "aws-external-anthropic.amazonaws.com"
    }
  }
}
```

With these conditions, the action is allowed only when the gateway makes the call and names one of Anthropic's two audiences.

While the policy is open, check two actions that need `"Resource": "*"`. `aws-external-anthropic:ListWorkspaces` is account-scoped and ignores a workspace ARN. `aws-external-anthropic:CallWithBearerToken`, required when the principal uses an API key, is a route-less authentication-layer action and can sit in the same Allow statement.